**Q: We run trypan blue counts with a 2x dilution and size cutoffs, and I'd like those analysis settings saved alongside the results. How would the Allotrope conversion skill record them?**

Processing parameters like these go in `data-processing-document`, which accompanies processed results in the Allotrope Simple Model (ASM). The field classification guide of the instrument-data-to-allotrope skill (Bio-Research plugin, anthropics/knowledge-work-plugins) gives this example:

```json
{
  "cell-type-processing-method": "trypan blue exclusion",
  "cell-density-dilution-factor": {"value": 2, "unit": "(unitless)"},
  "minimum-cell-diameter-setting": {"value": 5, "unit": "µm"},
  "maximum-cell-diameter-setting": {"value": 50, "unit": "µm"}
}
```

The method name is held in `cell-type-processing-method`. The dilution appears as `cell-density-dilution-factor` with the unit "(unitless)". The two size limits, `minimum-cell-diameter-setting` and `maximum-cell-diameter-setting`, are expressed in µm.